**Q: How do I get just the runnable query out of Claude's reply?**

Have Claude mark the query with tags, then cut the string at those tags. In the Claude Cookbook guide "Text to SQL with Claude" (September 23, 2024), the prompt sent to `claude-sonnet-5-5` ends with "Provide only the SQL query in your response, enclosed within <sql> tags." With the text of the Claude API reply stored in `result`, one line of Python extracts the query:

```python
sql = result.split("<sql>")[1].split("</sql>")[0].strip()
print("Generated SQL:")
print(sql)
```

The first `split` keeps what follows `<sql>`, the second keeps what precedes `</sql>`, and `strip()` removes leftover whitespace. The `sql` string is then ready to run against the database.